**`400` errors on file requests to a self-hosted server**

A `400` error on a file request to a self-hosted Claude Managed Agents server is what a missing beta produces. The server answers this way whether the request was uploading a file, listing files, reading one, downloading one, or using one. Clients upload just as they would to the hosted service, with one addition for the preview Files API on your own server, the `self-hosted-files-2026-12-09` beta:

```text
anthropic-beta: self-hosted-files-2026-12-09
```